**How Mean Reciprocal Rank is computed**

Mean Reciprocal Rank (MRR) in the Claude Cookbook's retrieval augmented generation (RAG) guide equals (1/|Q|) × the sum of 1/rank_i over all queries. Here |Q| is the total number of queries, and rank_i is the position of the first relevant item for query i. Only the first correct result of each query counts. The guide's Python function returns the reciprocal rank for one query, or 0 if no retrieved link is correct, and these values are then averaged:

```python
def calculate_mrr(retrieved_links: list[str], correct_links: set[str]) -> float:
    for i, link in enumerate(retrieved_links, 1):
        if link in correct_links:
            return 1 / i
    return 0
```